**Q: "Prompt engineering." What does it actually mean?**

Anthropic's article "Best practices for prompt engineering for 2026" (November 10, 2025) defines it as "the craft of structuring instructions to get better outputs from AI models." The definition covers four activities: how you phrase queries, how you specify style, how you provide context, and how you guide the model's behavior toward your goals. The article also explains why the effort matters. A poorly structured prompt might require multiple back-and-forth exchanges before the intent is clear, while a well-engineered prompt gets there in one shot. In Anthropic's framing, that is the gap between generic output and exactly what you need.